Customers of an SEO-audit service type in their own domains, and an agent on `claude-opus-5-5` opens them in a browser. The developer realizes that an ordinary-looking domain name could point at an address inside the company's network, and that no check on the URL text would notice.

The browser toolset (beta, Python and TypeScript SDKs) offers two URL-level checks, each with a blind spot. The URL policy, which approves the URL in each `navigate` call, doesn't see where a hostname resolves. Request interception in the driver, the code that operates the browser, can't see every request the browser makes.

An egress policy, meaning outbound rules that the container's network enforces, covers both gaps. Block link-local and private ranges in IPv4 and IPv6, and allow only the hosts the task needs. One limit remains: rules enforced outside the container, such as a cloud firewall, don't see loopback inside it.